**Q: What counts as "total comp" in the HR plugin's /comp-analysis skill?**

The compensation framework in that skill, from Anthropic's anthropics/knowledge-work-plugins repository, splits total compensation into four components:

- **Base salary**, meaning cash compensation.
- **Equity**, meaning RSUs (restricted stock units), stock options or other equity.
- **Bonus**, covering the annual target bonus and any signing bonus.
- **Benefits**, covering health, retirement and perks.

Benefits carry a caveat that the other three do not: the framework marks them as "harder to quantify". A signing bonus is grouped with the annual target bonus under bonus, and perks are grouped with health and retirement under benefits.